Ten minutes of silence is how a school timetabling app decides that its agent's big scheduling job is over. The timer can't say whether the job went well, and it fires during pauses too.

Claude Managed Agents (beta) marks the end explicitly. For an agent with dynamic workflows turned on, the session's stream carries `workflow_run.status_ended` when a workflow run ends. The event includes `workflow_run_id`, which identifies the run, and `result`, whose `type` says how the run ended. In C# and Go these are `WorkflowRunID`, `Result` and `Type`.

The developer can drop the timer, close the job on this event, and read the `type` inside `result` before telling staff the timetable is ready, because an ended run may have ended in error. Such a run gets `workflow_run.error` before its `workflow_run.status_ended`. A pause has a different event, `workflow_run.status_idle`.